Claude Code's `Unknown command` message, shown in interactive terminal sessions, usually has one of three causes. The first is a typo, such as `/hepl` for `/help`. The second is a real command whose requirement, such as platform, plan, or authentication method, isn't met in this session, which can happen with `/web-setup`, `/schedule`, or `/auto-mode-setup`. The third is a command from a plugin that isn't installed or an MCP server that isn't connected. Some commands disabled by organization policy reply with their own message instead, for example `Cloud sessions are disabled by your organization's policy`.